# Learning the Tool and Learning the Code

A developer who is new to both Claude Code and a project has two subjects to study, and Claude Code offers different help for each.

The first subject is Claude Code itself. One route is guided: running `/powerup` in the terminal provides interactive lessons with animated demos. The other route is conversational, since Claude can answer questions about its own features and limitations. It can explain complex areas such as MCP integration, enterprise configurations and advanced workflows. Typical questions look like these:

```text
how does Claude Code handle permissions?
```

```text
how do I configure Claude Code for Amazon Bedrock?
```

Two habits improve the results. A specific question earns a detailed answer, so it pays to name the feature in question. And when the answer should come from the current documentation, the prompt needs to ask Claude to check the Claude Code docs, as in "check the Claude Code docs: can Claude Code create pull requests?"

The second subject is the codebase, and here the difficulty is volume. Exploring a large project fills the conversation's context with file reads. Delegating the research to a subagent avoids this. The subagent does its reading in its own context window and returns a summary, so the main conversation receives the findings alone. An ordinary prompt is enough to request one:

```text
use a subagent to investigate how our auth system handles token refresh
```

Claude Code also supports custom subagents, which are defined with their own tools and prompts.